**Q: All our Anthropic SDK logs go through pino, but a notice about a deprecated model landed on the console instead. Misconfigured logger?**

Your setup is probably fine. In the Anthropic TypeScript SDK, warnings about a deprecated model or a deprecated `thinking` setting are written with `console.warn`, even when you've passed a custom logger:

```typescript
import pino from "pino";

const client = new Anthropic({
  logger: pino({ level: "debug" }),
  logLevel: "error"
});
```

With this client, a deprecated-model warning still goes to `console.warn` rather than to pino. Lowering the verbosity doesn't silence it either. Deprecation warnings can appear at any log level, and that includes `'off'`, which otherwise shows no log messages.